Two snippets sit side by side in the team chat of a bike-share company. Both are meant to start a run of the AI agent that plans overnight bike redistribution. One hands over a plain ID, the other builds an object, and a junior Java developer asks which one is the mistake.

Neither is. When the Anthropic Java SDK creates a Claude Managed Agents session with `client.beta().sessions().create`, the session builder takes the agent in either of two ways:

- the ID form, `.agent(agent.id())`
- a typed object, built with `BetaManagedAgentsAgentParams.builder()...build()`

The typed class is imported like this:

```java
import com.anthropic.models.beta.sessions.BetaManagedAgentsAgentParams;
```

Whichever form the bike-share code uses, the agent has to exist already. It is created first with `client.beta().agents().create()`, because the model, system prompt and tools are set on the agent.